"The diff is empty, so why is reasoning still being thrown out?" asks the developer of a construction site reporting tool on `claude-opus-5-5`. The tool sends the beta header `thinking-binding-controls-2026-08-01` to the Claude API, and its responses keep listing `input_transformations` entries with the reason `prefix_binding_mismatch`. That reason says the content before a thinking block no longer matches what the block recorded, which is preserved thinking's prefix check failing.

When `system`, `tools`, and `messages` all appear the same, three causes remain worth checking:

- An image or document URL whose content changed, such as a site plan replaced at the same address.
- An MCP server whose tool list changed between requests. The list can be pinned.
- A thinking block that the code left out, moved, or put back into the history.

The developer checks the plan URLs first, since crews upload new drawings daily.